**roadmap-update: Add item**

"Add item" is the operation in the roadmap-update skill, part of Anthropic's Product Management plugin, for placing a new feature, initiative or work item on a roadmap. The skill tells Claude to gather seven details: name, description, priority, estimated effort, target timeframe, owner and dependencies. Claude is also told to suggest where the item fits, basing the suggestion on current priorities and capacity.